**Claude Fable 5 set a record on Cursor's internal eval, correct? What was the number?**

Correct. Claude Fable 5 achieved 72.9% at Max effort on CursorBench, which set a new high, according to Anthropic's customer story about Cursor dated July 17, 2026. CursorBench is the internal benchmark that Cursor, an AI coding agent for professional software, uses to evaluate models on tasks simulating real developer work. The reported figure is tied to the Max effort condition, and "new high" describes the benchmark's standing as of that story.